The `/login` command is the required way to sign in to Claude Code before using its Chrome integration, which automates a browser through the Claude in Chrome extension. The account needs a direct Anthropic plan: Pro, Max, Ultra, Team, or Enterprise. Two other authentication methods aren't supported for Chrome integration. One is an API key, and the other is a long-lived token generated by `claude setup-token`.